**Which claim leads Anthropic to a SPIFFE workload's signing keys?**

To check a SPIFFE workload's token for Claude API access, Anthropic has to know who issued it and where that issuer publishes its keys. Under Workload Identity Federation with an issuer registered in `discovery` mode, one claim in the JWT-SVID (SPIFFE's signed JWT identity) starts that lookup. Its value is compared with the registered federation issuers, and the matching issuer's discovery document leads to the JSON Web Key Set. That claim is `iss`.